**When the broker is unavailable on a Mac**

A Mac can have Intune Company Portal installed, be enrolled in an MDM (mobile device management) system and be registered in Microsoft Entra ID, yet still have no identity broker for Claude Desktop on 3P to sign in through. All three are required, but so is one more item that the MDM must deploy. The missing piece is an Extensible SSO configuration profile, of type Redirect, that points at the Microsoft Enterprise SSO plug-in.